**Q: I maintain an authorization server used by MCP clients. Does SEP-2207 lay out when I have to issue a refresh token?**

No. Providing guidance for Authorization Servers is listed among the rejected alternatives in SEP-2207, the Model Context Protocol (MCP) proposal on refresh tokens that was created on 2026-02-04 and has Final status. The authors chose to rely on the OAuth and OpenID Connect (OIDC) specifications for that guidance, because it can vary. The proposal's Specification therefore sets requirements for MCP clients and for MCP servers acting as resource servers. Your Authorization Server retains discretion based on its policies, and clients MUST NOT assume that advertising support or requesting `offline_access` guarantees a refresh token. Refer to the current MCP specification for any later changes.